**Stopping after the eval that was requested**

A developer about to rewrite the prompt behind one flow of a six-flow Claude app asks for an eval, a graded test run over example inputs. The work is finished once that flow has its inputs, runner and grader. The other five flows would each need an eval of their own, and none of them is built now. Folding all six into a single harness is the mistake called building the grand unified eval.